Nadia's team ran Claude Code on Opus 4.7 and is moving to a newer model. She is writing the migration checklist and wonders whether Claude Code's built-in instructions to the model stay the same, given that nobody on the team ever configured them.

By default they don't. Claude Code has a full system prompt and a shorter one with abbreviated tool descriptions, selected by `CLAUDE_CODE_SIMPLE_SYSTEM_PROMPT`. When that variable is unset, Haiku 4.5, Sonnet 5, Opus 4.7, and earlier models in those families use the full prompt by default, and newer models use the shorter one.

To keep the full prompt after the move, Nadia adds this to `settings.json`:

```json
{
  "env": {
    "CLAUDE_CODE_SIMPLE_SYSTEM_PROMPT": "0"
  }
}
```

Either prompt keeps the full tool set, hooks, MCP servers, and CLAUDE.md discovery.